**Q: I keep turning on more connectors in Claude. Is there any downside, and what do they add to a chat anyway?**

A connector links Claude to an outside app or service and gives Claude tools. Tools are the actions Claude can take in that service, such as searching your calendar. The trade-off is space: the more connectors you turn on, the more room in the chat their tools can take up. Loaded tools leave less room for your messages and files. You can influence this by choosing when Claude loads connector tools, using the **Connectors in new chats** menu under **Settings > Capabilities** on claude.ai or in the Claude desktop app.